**How can I tell whether Claude Desktop on Windows used OpenSSH or its own SSH client for a session, and why?**

Search `ssh.log` in Claude Desktop's logs directory. Each client leaves its own marker when it connects an SSH remote session:

- `master ready for` means that the OpenSSH client connected.
- `[SSH2Connection] Connected to` means that the built-in client connected.

When both appear for one connection, the later one counts. To learn why that client was chosen, search the same log for `this connection attempt uses` and read the end of the line. For example, it ends with `host_kept` for a host that was already in use.